**Self-test: when does the 10 percent endpoint premium apply to Claude?**

Decide for each case whether the premium over global endpoints is charged, then read the answer.

**1. Claude Haiku 4.5 on an Amazon Bedrock global endpoint.**
No. Global endpoints use dynamic routing for maximum availability and are the baseline against which the premium is measured.

**2. Claude Opus 4.5 on an Amazon Bedrock regional endpoint.**
Yes. A regional endpoint guarantees that data is routed through specific geographic regions and costs 10 percent more. Bedrock offers the two endpoint types starting with Claude Sonnet 4.5, Claude Haiku 4.5, and Claude Opus 4.5. The way to set up either one depends on whether the code calls `bedrock-mantle` or `bedrock-runtime`.

**3. Claude Opus 4.5 on a multi-region endpoint of Claude Models on Google Cloud (Google managed).**
Yes. Routing there is dynamic, but it stays within a geographic area, and the price is 10 percent above the global endpoint's. Multi-region endpoints are offered alongside global ones from the Claude 4.5 models onward.

**4. Claude Sonnet 4.6 on a regional endpoint of Claude Models on Google Cloud (Google managed).**
Yes. That platform offers regional endpoints for Claude Sonnet 4.6 and earlier models, and they carry the same premium as multi-region endpoints.

**5. A request to the first-party Claude API with default settings.**
No. The Claude API is global by default. Its data residency options are priced separately from the endpoint premium on the two partner platforms.

**6. A workload costs $500 on a Bedrock global endpoint with a Claude 4.5 model. What does it cost on a regional endpoint?**
$550.